Bad results from a new live run are to be recorded alongside good ones in the anthropics/single-agent-loop-kit repository: the run is stored in `examples/support-desk/example-run/` with its results exactly as they came out. A pull request must also disclose when a change was only checked offline, and "What has run on a real model" in `README.md` has to remain true. Together these requirements form the rule on saying what was actually run, found in the CLAUDE.md of Anthropic's single agent loop kit.